`slack_channel_set_up_settings_conflict` calls for caution with the channel ID in the response. The Claude Tag API (beta, Claude Enterprise organizations only) returns it with status `409` when another change overlapped a Slack channel setup request. The request stored no setting, apart from the reply mode exception. Because the other change might have removed or replaced the channel, don't rely on `error.details.slack_channel_id`. Send the setup request again if you still need it.